A crossword publisher has moved its clue-suggestion tool onto a self-managed k3s cluster. The pod is running, but a green status only proves that the container started, and the developer wants evidence that it can authenticate to the Claude API.

The tool uses Workload Identity Federation (WIF), in which the pod's projected Kubernetes service account token, a signed JWT, is exchanged for an Anthropic access token. The result of that exchange is the thing to inspect. When it succeeds, the response holds an `access_token` that starts with `sk-ant-oat01-` and an `expires_in` value counted in seconds. When it is refused, the failure can arrive as a `401` `authentication_error` with the message `Authentication failed`. That response is opaque, so the developer looks up the deny reason on the authentication history page in the Claude Console.